A data analyst has a dashboard full of separate AI-usage counters, and none alone tells her whether the spending produces shipped work. The Claude Code ROI guide in the `anthropics/claude-code-monitoring-guide` repository recommends combining Claude Code's telemetry metrics in four ways.

Session count with pull request (PR) count measures conversion from Claude sessions to completed work. Token usage patterns with commit frequency help show whether high token usage correlates with code quality. Code edit tool decisions, the permission decisions on suggested changes, track developer confidence in Claude's suggestions. Cost per PR comes from dividing total costs by PR count over a time period.

The guide's key insight is that the built-in metrics work best when combined with existing Git and project management data, so her analysis should bring in those records too.